**Q:** New to srt. A colleague says that even if I allow writes to the whole project folder, an agent still can't touch `.bashrc` or drop in a git hook. True?

**A:** True. Anthropic Sandbox Runtime (srt) has mandatory deny paths: sensitive files and directories that are always blocked from writes, even when they fall inside an allowed write path. You don't add them to `denyWrite`; the protection is automatic, as defense-in-depth against sandbox escapes and configuration tampering. With `allowWrite: ["."]`, both of these still fail:

```bash
$ srt 'echo "malicious" >> .bashrc'
/bin/bash: .bashrc: Operation not permitted

$ srt 'echo "bad" > .git/hooks/pre-commit'
/bin/bash: .git/hooks/pre-commit: Operation not permitted
```